**Two clients, side by side**

A Keycloak realm that accepts workload authorization grants from self-hosted Claude Managed Agents has one required client and one conditional client.

| | Deployment's client | Introspection client |
| --- | --- | --- |
| When it exists | Always | Only if the MCP server introspects tokens |
| **Client authentication** | On | On |
| Other required capability setting | **JWT Authorization Grant** is the only flow | **Standard Token Exchange** is off |

The deployment's client carries most of the configuration. Its ID can't be the deployment's issuer URL. It allows the identity provider that was added for the deployment, and its **Credentials** tab is set to **Signed JWT**. On **Advanced**, a **Custom audience mapping** runs from that provider to the issuer URL of the realm, a value such as `https://keycloak.example.com/realms/tickets`. On **Client scopes**, everything except `basic` is removed, which means paging forward to reach `roles` and `web-origins`. In its dedicated scope, **Full scope allowed** is off.

The introspection client has few settings of its own, but its presence changes every client scope created for the MCP server. All of those scopes have **Include in token scope** turned on and an **Audience** mapper with the MCP server's URL in **Included Custom Audience**. With an introspection client in the realm, each scope needs another **Audience** mapper, and this one names the client in a different field, **Included Client Audience**.

The two audience settings are easy to confuse. The **Custom audience mapping** sits on the deployment's client and holds the realm's issuer URL. The **Audience** mappers sit on client scopes and hold the MCP server's URL or the introspection client.